**Paraphrase is fine everywhere in a compaction summary as long as the gist survives, isn't it? We summarize on the client with Claude Fable 5.1.**

Not everywhere. Anthropic's summarization instruction for client-side compaction, where your own code condenses the history, lists six things for Claude Fable 5.1 to preserve, and two of them require exactness:

```text
(3) anything that was asked for, decided, agreed, ruled out, or established as a preference, constraint, or boundary — stated exactly
```

```text
(6) specific details that would be hard to reconstruct — names, numbers, dates, exact wording, links or references — kept exactly
```

So if a user said "don't touch the billing module" or supplied a ticket number and a deadline, the summary should state that boundary exactly and keep the number and date as given. The model's own explanations and reasoning are what the instruction lets it condense heavily.